`/code-review`, from Anthropic's code-review plugin in anthropics/claude-plugins-official, tells its reviewing agents: "We only want HIGH SIGNAL issues." Three kinds qualify. The first is code that will fail to compile or parse (syntax errors, type errors, missing imports, unresolved references). The second is code that will definitely produce wrong results regardless of inputs. The third is a clear violation of a CLAUDE.md guideline file where the exact rule can be quoted. Style or quality concerns, issues that depend on specific inputs or state, subjective suggestions and uncertain findings are not to be flagged.